**Q: I'm new to Zoom RTMS and want the camera feed of one specific person in a meeting. What steps do I follow, and can I watch two people at once?**

The RTMS troubleshooting guide in the partner-built Zoom plugin (from Anthropic's knowledge-work-plugins repository) gives this sequence:

1. Open the video media socket with `VIDEO_SINGLE_INDIVIDUAL_STREAM`.
2. Handle `PARTICIPANT_VIDEO_ON` and `PARTICIPANT_VIDEO_OFF`, which report whose camera is available.
3. Choose one `user_id`.
4. Send `VIDEO_SUBSCRIPTION_REQ`.
5. Wait for `VIDEO_SUBSCRIPTION_RESP`.

Watching two people this way won't work, because only one participant stream is supported at a time. A newer subscription overrides the previous participant stream, so subscribing to a second person replaces the first person's video.